**Q: Fastest way to hook my AI agent up to TestDino?**

Add TestDino's hosted remote MCP server, the service that exposes TestDino test data to AI coding agents, to your agent's MCP config. The TestDino quick start gives this entry:

```json
{
  "mcpServers": {
    "testdino": {
      "url": "https://mcp.testdino.com"
    }
  }
}
```

The server is named `testdino` under `mcpServers`, and its only field is `url`, set to `https://mcp.testdino.com`. After saving the config, reload the client and start a new chat. The new chat matters because, according to TestDino's troubleshooting notes, some clients attach MCP tools only at chat creation.